# Troubleshooting: a local Claude Cowork project is gone from the projects list

**Symptom.** A classic Claude Cowork project that you created from a folder on your computer no longer appears as a local project in Claude Desktop.

**Likely cause: it was moved to your Claude account.** Claude Desktop moves such projects automatically, and the original local project leaves the list afterward. Each project keeps its name, so look for that name among your projects. The move happens in Claude Desktop on Pro, Max, and Ultra plans. On Team and Enterprise plans, it happens once Chat and Cowork unified, the combined chat and Cowork experience, is on for you.

**Were my files uploaded or deleted?** Neither happened. The project's folders and files stay on your computer.

**Where are my earlier sessions?** Sessions that ran on this computer stay there, and Claude Desktop lists them under the project.

**Where did my instructions go?** The name, description, and instructions, including any Google Drive links, move to your Claude account. If the local project was linked to a project in Claude, check that linked project, because the description and instructions go into it instead.

**Why didn't the memory come along?** A copy of the project's memory moves only if memory is on for your account.

**Other possible cause: the project was archived.** Archiving a Cowork project removes its metadata from the UI without removing that metadata locally. Related files and folders stored on your computer are not affected.